**When IdP groups don't match your teams**

Some organizations have identity provider (IdP) groups that don't line up with functional teams like finance or sales, so filtering by group won't isolate the team they want to analyze. On Claude Enterprise plans, the fix is to have the IdP send each user's department and cost center through SCIM. Smart reports can then be scoped by department or cost center.